Sam, a product designer, is holding off on bringing Claude into the design team's Slack. He assumes it will only post text answers, and that it will be pointless until someone finds time to connect the team's software.

Neither assumption holds for Claude Tag, which makes Claude a member of a Slack workspace. Replying in a thread is only part of what Claude does there: it can take action directly in the team's tools and also in an individual's own tools. And with no tools connected at all, Claude can already do useful work in any place it has been added. It has read the channel before it answers, so Sam can type `/invite @Claude` in the design channel today and tag Claude with a question about the team's recent discussion.